An office manager at an animal rescue hears that Anthropic has added new tools for charities. He wants to know what they cost, what he has to install and where to begin.

He has nothing to buy or install if the rescue is on a Claude Team or Enterprise plan. The Claude for Nonprofits plugin, released on October 26, 2026, is installed automatically for nonprofits on those two plans, at no additional cost. For a first step, Anthropic recommends asking Claude to map where the organization keeps its information. That step comes first because the plugin's other skills build on the map. Once that is done, the office manager can visit Claude Academy to see the skills at work. A nonprofit that is not yet using Claude can look at Anthropic's plans and pricing.